**Q: I'm new to Zoom's Cobrowse SDK. I assumed I only had to initialize it on the customer's page and use one generic kind of token for everybody. Is that how setup works?**

Not in the typical flow described by the cobrowse-sdk skill of the Zoom plugin, a Claude plugin for planning, building and debugging Zoom integrations. Setup there has two steps. First, the SDK is initialized on both pages: the customer page and the agent page. Second, you generate JWT tokens that are role-specific, meaning that a token is tied to a role in the session. Once those two steps are done, the customer starts a session and receives a PIN, and the agent joins with it.